Researchers who want to design antibiotics or prioritise vaccine targets against drug-resistant pathogens from within Claude can find a connector for that purpose in the Claude marketplace. The work is done by a biological foundation model from Basecamp Research called EDEN, and its use through the connector is limited to research only. The marketplace lists this connector under the name EDEN by Basecamp Research.